An infrastructure engineer at a sports apparel brand updates the inventory of what runs inside the company's Azure tenant. He lists the Claude model there because its deployment has "Azure" in its hosting label.

That entry is mistaken. The company uses Claude Desktop on third-party (3P) mode, which sends inference through a configured provider, with a Microsoft Foundry deployment set to Hosted on Azure, one of Foundry's two hosting options for Claude models. Such deployments run inference in an Anthropic-operated service on Azure infrastructure, not in the customer's Azure tenant. Anthropic processes prompts and completions on Azure infrastructure and stores retained content there. Retained content includes content flagged by Anthropic's safety systems for Anthropic to review. The engineer should record inference as outside the tenant, on Azure, and operated by Anthropic.